A `stop_reason` of `"tool_use"` in a Claude API response means that Claude has decided to use a tool. As described in July 2024, the developer's code then does three things. It extracts the tool name and the tool input from Claude's request, it runs the tool code client-side, and it sends the output back to Claude in a `tool_result` content block.